**I just joined my company's Claude Enterprise org, and I had a personal Claude account on the same work email. Do I have to shut the old one down? I figured all my stuff would carry over anyway.**

Closing it is your choice in most cases. After joining a Claude Team or Enterprise organization, you can keep both the personal account and the organization account, or close the personal one. The exception is when your organization has claimed your account, in which case keeping both isn't an option.

Don't count on a complete transfer: not everything moves from a personal account to the organization. Find out what moves before you close anything. While you have both, you switch by clicking your initials or name in the lower left corner.